**Anti-pattern catalog: Claude API token savings that backfire**

**The vanishing handbook.** A team moves a reference document out of the prompt and behind a tool, then celebrates the smaller prefix. The model may now spend extra turns discovering and fetching what it once read inline. On the workload in Anthropic's cookbook, wrapping the manual in a tool cost the same as explicit cache breakpoints and gave up accuracy. *Remedy:* validate the change against an eval before keeping it.

**The nibbling clear.** Context editing, the server-side clearing of old tool uses or thinking, is set to fire on nearly every turn and remove a little each time. *Remedy:* set a high trigger so that a few large batches do the work, and set `clear_at_least`, the minimum a clear must remove. Smaller clears are then skipped as not worth the cache write.

**The one-line summary brief.** Compaction, the server-side summarize-and-continue edit, is given `instructions` such as "be concise" on the assumption that the default prompt still applies. It does not, because a custom string replaces the default summarization prompt. *Remedy:* write the string so that it asks for the task-critical state the default would have kept.

**The restless pruner.** Client code shortens old tool results a bit on each turn, causing a new prompt cache miss every time. *Remedy, for models without the preserved-thinking check:* prune at natural boundaries such as the end of a work phase and leave the message array byte-identical in between, which costs one cold miss per prune. On models that run the check, which compares the conversation as sent, a client-side prune invalidates later thinking blocks.